After his company packaged its Claude Code practices into shared plugins, Emeka, an engineering manager, realized nobody was responsible for approving changes or keeping the content up to date. Anthropic's article "The path to an AI-native SDLC" says shared plugins need clear owners.

The suggestion is two or three engineers from different teams, who approve the content and keep it current. If Emeka can't staff that, the minimum is to give one person authority over settings and plugins. Distribution doesn't have to depend on each developer either, because managed settings can install the plugins for everyone. This advice is part of recording what the first teams learned where the whole company can use it, by moving private laptop setups into shared skills, plugins and managed settings.